Getting a new TypeScript Claude Agent SDK project running takes two shell commands once scaffolding is done, one to write the API key into `.env` and one to start the agent:

```bash
echo "ANTHROPIC_API_KEY=your_key_here" > .env
npm start
```

Before them, the developer has run `/new-sdk-app`, answered its interactive questions and let it verify the setup. Afterward, whenever the code changes, the request "Verify my SDK application" checks it again. This sequence is the typical workflow that Anthropic's Agent SDK Development Plugin gives as its example.